The shared company profile of the claude-for-legal plugins, as described by the `regulatory-legal` plugin's `cold-start-interview` skill, holds nine items: practice setting, company name, industry, what the company sells, size, jurisdictions, regulators, risk appetite and escalation names. The skill says these should not be re-asked if the profile exists. Plugin-specific questions stay with each plugin; the skill's examples are playbook positions, review framework, house style and supervision model.